**Why a blocked Claude Fable 5 response may suggest no retry model**

A request to Claude Fable 5 that is blocked by a safety classifier and has no `fallbacks` parameter returns a refusal with no suggestion of which model to try next. That absence is expected. The API names a retry model only if two conditions hold together: server-side fallback (beta) was configured, and the fallback couldn't run, as when Opus 4.8 is overloaded or its rate limit is exhausted. Under those conditions the model ID shows up in `stop_details.recommended_model`.